**Six access values on a Claude Security scan settings change**

The strings "owner", "member", "organization_share", "organization_admin", "organization_capability" and "unspecified" can all appear on the activity that the Claude Compliance API records when a repository's scan settings are changed in a Claude Security scan project. A client reading `GET /v1/compliance/activities` should also accept null or a missing field. The six values belong to `access_via` on activities of type `claude_security_scan_project_asset_updated`.